The billing role cannot be given to a user at the moment the Claude API adds them to a Workspace through `POST /v1/organizations/workspaces/{workspace_id}/members`. A new member can be made `"workspace_user"`, `"workspace_restricted_developer"`, `"workspace_developer"` or `"workspace_admin"`, but `workspace_billing` is excluded. The choice is made in Create Workspace Member's `workspace_role` body parameter, whose type name, `NoBillingWorkspaceRole`, reflects the exclusion.

```json
{"user_id": "user_01WxYzAbCdEfGhJkMnPqRsTu", "workspace_role": "workspace_restricted_developer"}
```